**Q: What kinds of tasks qualify as a real extension for above-level social studies students in the `k12-lesson-differentiation` skill?**

Rule R7 of the social studies reference in Anthropic's skill requires at least one of four types:

- **New cognitive operation:** at-level students source or describe, while above-level students corroborate, evaluate or construct an argument (a Bloom / Webb DOK shift).
- **Historiographic or disciplinary insight:** the task surfaces a scholarly debate, interpretive tension or methodological question, asking "how do we know" and not just "what happened."
- **Forward-standard preview:** the task carries a real analytical demand from the forward-progression standard, not just its vocabulary.
- **Open generative task:** the student produces something new, such as a historical argument, counterargument, civic proposal or map with a claim.

One type is enough to meet the requirement.